# Defaults, nulls and removals in the `traces` settings compared

The `traces` attribute of `anthropic_telemetry_destination`, an OpenTelemetry destination resource in the Anthropic Terraform provider, has four optional settings. They treat a missing or null value differently.

| Setting | On create | Null |
|---|---|---|
| `content_mode` | Defaults to `metadata_only` | On update, sets `metadata_only` |
| `enabled` | Defaults to true | Not allowed |
| `endpoint_url` | `null` equals leaving it out | On update, removes the URL |
| `max_content_bytes` | Leaving it out equals `null` | Sets no bound |

**`content_mode`** decides what exported spans contain and accepts "metadata_only" or "content". The `content` mode adds model prompts, responses, and tool inputs and outputs.

**`enabled`** is a Boolean that decides whether the destination receives traces.

These two share a Terraform behavior: deleting the line from the configuration keeps the destination's current value. A destination set to `content` goes on exporting content until you write `content_mode = "metadata_only"`. Traces that were switched off stay off until you write `enabled = true`.

**`endpoint_url`** names a custom traces URL. Once `null` removes it on update, the API posts traces to the destination's top-level `endpoint_url` with `/v1/traces` appended. Changing `traces.endpoint_url` alone keeps the registered headers.

**`max_content_bytes`** caps the bytes of content in one exported span, from 1 up to the API's maximum. With no bound set, only the API's maximum applies. A value above the maximum produces an error that states the maximum.